When a role's blanket access covers stable features only, the features included are the ones that count as stable at the moment the permission is checked. They form a subset of the product-feature entitlements granted by the broader mode, `capability_access_all`, and neither mode includes model-access entitlements. The `anthropic_beta_rbac_role_permissions` data source in the Anthropic Terraform provider (public beta) reports this narrower mode as the action `capability_access_all_ga`.